**"Any other case" in the Helm setup rerun steps**

"Any other case" is the Helm branch for rerunning MCP tunnel setup in Claude Enterprise when neither the first install nor an upgrade failed. It tells you to leave the release installed and apply the change. An install that uses its own certificate authority (CA) needs one addition to run setup, the `setup.force` flag placed after the values file:

```bash
-f values.yaml --set setup.force=true
```